A recipe-planning service has one helper that pulls `data.id` out of every notification from Claude Managed Agents and passes it along as "the thing that changed." The developer is cleaning up the handler and wonders whether that shortcut is worth keeping.

It should go. In Managed Agents webhook payloads, the generic `data.id` field is deprecated. A handler identifies the affected resource by the ID field named for that resource: `data.session_id` for a session, and `data.vault_credential_id` for a `vault_credential.refresh_failed` event. A session payload can show the same value in `data.id` and `data.session_id`, but the named field is the one to read.

In Python, where `event` is the result of `client.beta.webhooks.unwrap()` and `notify_user` and `alert_oncall` are the service's own functions:

```python
data = event.data
match data.type:
    case "session.status_idled":
        session = client.beta.sessions.retrieve(data.session_id)
        notify_user(session)
    case "vault_credential.refresh_failed":
        alert_oncall(data.vault_credential_id)
```